Calls on your own encryption key should fall into two groups once it is attached to an Enterprise Frontier Safeguards workspace, in beta on Claude Platform on AWS: those from your team, and those from the service principal permitted by the key policy. Report any caller outside those groups to your Anthropic account team. AWS CloudTrail marks the second group in `userIdentity.invokedBy`, where the principal appears as `aws-external-anthropic.amazonaws.com`.